Narrow, workflow-specific Agent Skills are the recommended starting point for teams building on Claude, in preference to broad, multipurpose ones. As patterns emerge across the organization, related Skills can be consolidated into role-based bundles, which group Skills by organizational role. Evaluations decide the timing: merging narrow Skills into a broader one should wait until the merged Skill shows equivalent performance.